**I searched my Claude Code session transcript for auto mode's classifier calls and found nothing. Are they tracked anywhere?**

They are, but the session transcript is the wrong place, because the individual classifier requests don't appear there. These are the safety checks Claude Code sends itself when auto mode's server-side checks aren't reaching the session. On Claude Code v2.1.326 and later, they're included in your `/usage` totals and your OpenTelemetry totals if you use credentials such as an API key, a cloud account, or an Enterprise `/login` sign-in. Check your version and credential type first, then look in the `/usage` dialog or your OpenTelemetry data.